Handover day has arrived for a customer-review sentiment dashboard on Azure Kubernetes Service (AKS). The acceptance checklist has a line reading "cluster can sign in to Claude", and the engineer needs a concrete pass or fail condition to put next to it.

The cluster uses Entra Workload Identity with Anthropic's Workload Identity Federation. The test runs from inside a labeled pod, one configured for Entra Workload Identity. The pod sends its Kubernetes-projected token (the file at `AZURE_FEDERATED_TOKEN_FILE`) to Microsoft Entra's token endpoint, then exchanges the resulting Entra token at `POST /v1/oauth/token`.

A pass is HTTP `200` with an `access_token` that starts with `sk-ant-oat01-` and an `expires_in` value in seconds. A failed exchange returns `401` `authentication_error` with the message `Authentication failed`. That response is opaque, so the checklist should point to the authentication history page in the Claude Console for the deny reason.